**`url`, `name` and `description`**

`url`, `name` and `description` are three optional string parameters for updating a Claude API organization webhook endpoint. `url` is the HTTPS URL that deliveries are sent to, with a minimum length of 1. `name` is a short label, and `description` holds notes about the endpoint. Only the ones included in the body of `POST /v1/organizations/webhooks/{webhook_endpoint_id}` change. The beta requires `anthropic-beta: webhooks-2026-10-07`, is turned on by Anthropic per organization, and is not available with HIPAA readiness enabled.